**Is the default effort still `high` after moving from Opus 5 to Opus 5.5?**

*I swapped the model in my Ruby service and touched nothing else. I've never set effort on any Claude API request, so I assumed I'm getting the same level as before.*

The default changed with the model. Claude Opus 5 defaults to `high`, while Claude Opus 5.5 defaults to `medium`, as do Claude Opus 5.6 and Claude Sonnet 5.6. Your unchanged requests now run at `medium`.

On those three models thinking is always on, and `output_config.effort` is the setting that controls its depth. Set it explicitly if you want a level other than the default. Don't reach for a thinking budget or `{ type: "disabled" }`, because both return a 400 on these models.